**Leaving sensitive details out and saving a copy before importing to Claude**

Anyone who prefers that certain sensitive details never reach Claude can handle that before importing, by changing the wording of the request sent to the old AI service. Keeping a personal record is possible as well: where that service can generate files, ask it for a Markdown file of the memory. Both adjustments are made when using Anthropic's recommended memory export prompt, the first step of Claude's experimental memory import.